**The permission behind `anthropic.com/last-active`**

Before a handoff resumes a suspended sandbox, `cma-dispatcher` stamps the annotation `anthropic.com/last-active`. Anthropic's dispatcher puts it on the object that it treats as a CMA session's handle, which is a SandboxClaim under `-claim-mode sandbox_claim` and a Sandbox under `-claim-mode direct`. Setting the annotation requires one Kubernetes RBAC verb on that object, and the verb is `patch`.